A Claude Code user does not have to approve every command an agent wants to run when a classifier does the checking instead: it looks at each action and stops the ones that appear potentially harmful. This arrangement is called auto mode, and Anthropic stated on August 7, 2026, in "Running auto mode in production," that it had become Claude Code's default setting.